The Google Compute Engine MCP server on the Claude marketplace lists five tools whose names cover the lifecycle of an instance: `create_instance`, `delete_instance`, `start_instance`, `stop_instance` and `reset_instance`. A sixth tool, `set_instance_machine_type`, is named for setting an instance's machine type. The listing gives these tools by name only, without parameters.